**Does Claude Haiku 5.5 charge one flat rate no matter how long the prompt is?**

*I budgeted $0.10 per million input tokens across the board. Some of my prompts are around 150,000 tokens. Is my math right?*

Not for those prompts. Claude Haiku 5.5 has two price tiers, and prompt length decides which one applies. Prices are per MTok, meaning per million tokens.

| Prompt length | Input | Output |
| :-- | :-- | :-- |
| Up to 100,000 tokens | $0.10 / MTok | $0.50 / MTok |
| Over 100,000 tokens | $0.50 / MTok | $2.50 / MTok |

Your 150,000-token prompts fall in the upper tier, at $0.50 for input and $2.50 for output per MTok. The output rate also follows the prompt's length, and both upper rates are five times the lower ones.